Claude Code mods, the plugins whose JavaScript or TypeScript event handlers run inside Claude Code, aren't sandboxed. Turning on sandboxing in Claude Code isolates the Bash commands that Claude runs. A process that a mod starts is not one of those commands and runs outside the sandbox, so the sandbox doesn't contain it even while the feature is on.